Archive and recreate is the procedure in Claude Managed Agents (beta) whenever a vault credential has to point somewhere new, because an update cannot do it. This applies to a different MCP server address, another environment variable name, a new token endpoint or a new OAuth client ID. Each of those values is fixed when the credential is created. The locked fields, called structural fields, are `mcp_server_url`, `secret_name`, `token_endpoint` and `client_id`.